A 2-10x acceleration in development velocity was the result that one customer attributed to Claude and the Claude Code coding agent in Anthropic's August 20, 2025 announcement. The same customer reported taking on significantly more ambitious projects because of that gain. The claim came from Co-founder and Chief Science Officer Peter Swartz of Altana, the AI-powered Product Network connecting the global supply chain.